**Which identifiers a credential deletion needs**

Deleting a vault credential through the Claude API takes two pieces of information: which vault holds the credential, and which credential should be removed. Each is passed as a string in the URL path of the beta Delete a Credential endpoint. The containing vault is named by the path parameter `vault_id`, and the credential being deleted is named by the path parameter `credential_id`, which follows it in the URL.